**`includeContext` soft deprecation in SEP-1577**

`includeContext`, a param of `sampling/createMessage`, was soft-deprecated for every value other than `"none"` by SEP-1577, a Model Context Protocol (MCP) proposal created on 2025-09-30. The values `"thisServer"` and `"allServers"` became fenced behind a client capability, `clientCapabilities.sampling.context`. Servers SHOULD avoid those two values, because future spec releases may remove them. Their present status is given by the current MCP specification and its changelog.